**Order of operations: export first or delete first?**

*Reviewing a teammate's script. It flags a file for data loss prevention, calls `DELETE` through the Claude Compliance API, and then fetches the content for the incident record. Does the order matter?*

It matters, and the script has it backwards. A hard-delete through the Compliance API is permanent: the content is not retained, and no recovery window follows the call. By the time the fetch step runs, nothing is left to return.

Reverse the steps. Retrieve the target content, write it to your own archive, and issue the `DELETE` only after that. The same ordering applies to every workflow that might end in a hard-delete. Whoever calls the `DELETE` endpoint controls this outcome, so the safeguard has to live in the calling code.